**`thinking-binding-controls-2026-08-01` without the setting**

`thinking-binding-controls-2026-08-01`, a Claude API beta header, can be sent alone, leaving `prefix_mismatch_behavior` unset. It then adds an `input_transformations` array to each response and changes nothing about what the model receives. This matters for Claude Fable 5.1, Claude Opus 5.5, Claude Sonnet 5.5, and Claude Haiku 5.5, where thinking blocks that fail the prefix check (their preceding content changed) might reach the model with no error. Logging the array for every production response reveals those blocks.